A developer who wants some Zoom Team Chat messages to appear from a user and others to appear from a bot does not need two separate applications. One app may call the Team Chat API for the user-level messages and the Chatbot API for the bot-level ones. That answer comes from the API Selection Guide in the team-chat skill of the Zoom plugin, a partner-built Claude plugin in anthropics/knowledge-work-plugins, which treats a supposed limit of one API per app as a misconception.